With no formative assessment data to go on, a differentiated science lesson still needs a picture of the below-level student. The assumed learner has "perceptual access without explanatory language," probably carries one or more common misconceptions about the disciplinary core idea, and needs structure to get from an observation to a model or a CER (claim, evidence, reasoning) explanation independently. The nearest conceptual prerequisite may also be insecure. Rule R8 of the science reference in the `k12-lesson-differentiation` skill (anthropics/k12-teacher-skills) defines this default profile.